**Q: Am I right that the Common Room plugin's call-prep skill is only for getting ready before a meeting?**

No, it covers both sides of the call. The `call-prep` skill, part of the partner-built Common Room plugin in Anthropic's knowledge-work-plugins repository, prepares a seller for a customer or prospect call using Common Room signals, and it also logs what came out of the call afterwards. Preparation requests that trigger it include "prep me for my call with [company]", "prepare for a meeting with [company]" and "what should I know before talking to [company]". Follow-up requests include "log my call with [company]", "what came out of my call with [company]" and "update Common Room after my meeting". Its description also names any other call preparation or follow-up request as a trigger.